Being the best collaboration platform for agents and teams is the goal that product manager Eric Liu described for Notion, the collaborative AI workspace, in a Q&A with Anthropic. Reaching it, he said, involves having the best agents work natively inside the product. As for which agent led the list, Liu named Claude, calling it "the number one external agent people wanted to use in Notion."